Student identities and an institution's intellectual property (IP) are both protected on one Claude-powered platform for higher education, its CEO said. In David James Clarke IV's words, "All our student identity information is anonymized, and all institutional IP, including the content we use for retrieval-augmented generation, is protected." Anthropic's case study says secure instance "vaults," protected data processing, SSO authorization and secure API authentication come from Amazon Bedrock, which Clarke's company, Praxis AI, uses to access Claude.